`claude.googleapis.com` is the service that serves the API for Claude Models on Google Cloud (Anthropic managed). Enabling it on a Google Cloud project creates a service agent for that project. Leave the service agent's role grants in place. If they are removed, Claude Models on Google Cloud (Anthropic managed) stops working in the project.